# How to create a self-managed seat tier in Claude for government

A seat tier sets which Claude models a user can access and how much that user can spend. A self-managed tier is one that your organization creates itself. These steps are for organization owners.

**Before you begin.** Your tenant must have allowed organizations to manage their own seat tiers; otherwise you can't create, edit, or delete them. Also confirm that your billing account has credits before anyone is placed on the tier, or their requests are refused.

1. In the organization admin portal, go to **People > Tiers** and click **New seat tier**. When the button is missing, ask a tenant administrator to turn on the setting. If it is already on, contact your Anthropic representative.
2. Enter a **Five-hour spend limit** and a **Seven-day spend limit**. Each is a per-user amount in dollars, and the two run at the same time. A user who reaches either one has further requests refused until that limit resets.
3. Choose the **Allowed models**. An empty list gives users on the tier no model access. Include at least one model that isn't marked **Deprecated**, since Claude Desktop's model picker leaves deprecated models out.
4. Pick a **Default model** from the allowed models. New chats, tasks, and Code sessions in Claude Desktop start on it for users who haven't picked a model or effort level in the model picker.
5. To have every new chat, task, and Code session begin on the default, select **Always start with the default model**. This option needs a **Default model** and Claude Desktop 2.110.0 or later.